**MCP Tasks extension: advice for existing client code**

The Tasks extension for the Model Context Protocol does not force client implementors to change their public contract. SEP-2663 (created 2026-04-27) advises that existing code returning a fixed shape, such as a `tools/call` method that returns `CallToolResult`, can drive the task polling flow internally and surface only the final, completed result. New implementation surfaces MAY expose the task lifecycle directly for applications able to use it. SEP-2663 is preserved as a historical record, with the current specification authoritative.